**Building the next request after an HTTP 500 inside a tool**

An HTTP 500 from a backend service leaves your client tool with an error message and no data for Claude. The next Claude Messages API request still answers the call. Put the error text where the result would normally go, identify the call by its ID, and flag the failure. All three belong in a `tool_result` block inside a `user` message, in the fields `content`, `tool_use_id` and `is_error`.

```json
{"type": "tool_result", "tool_use_id": "toolu_01A09q90qw90lq917835lq9", "content": "ConnectionError: the weather service API is not available (HTTP 500)", "is_error": true}
```